# How to pick a credential for `data_controls` requests on Claude Platform

The two `data_controls` requests set the encryption keys or buckets for Claude Models on Google Cloud (Google managed). In a Claude Console organization, both are sensitive actions, which API keys can't perform by default.

```
POST /v1/organizations/providers/google/projects/{project_number}/data_controls
POST /v1/user_profiles/{user_profile_id}/providers/google/data_controls
```

**Step 1: Rule out the Console Admin API key.** Neither request accepts it, and turning on **Allow API keys to perform sensitive actions** doesn't help. The key has no user or service account behind it, which is why that setting unlocks only some sensitive actions for it.

**Step 2: Start with an access token.** The project request takes a token with the `org:admin` scope. The user profile request needs the `user:developer` or `workspace:developer` scope instead. Unset `ANTHROPIC_API_KEY` first, because the SDK and the `ant` CLI send the key when both credentials are set.

**Step 3: Fall back only if the tool takes nothing but an API key.** Use a personal key or service account key that's scoped to the organization. An admin must also turn on **Allow API keys to perform sensitive actions** on the Claude Console's Security page. While it's on, someone who finds a leaked key can perform sensitive actions, so turn it off once nothing needs it.

The same order of preference, an access token and then an organization-scoped personal or service account key, applies to setting a workspace's External Storage or human review and to changing OpenTelemetry destinations or the workspaces that they cover.